Members of a gym chain ask its app things like "when can I swim?", and keyword matching fails because the relevant notice says "pool hours". The developer keeps extending a synonym list by hand.

Semantic search replaces that list. Text is converted into embeddings, vectors that capture meaning, and a nearest neighbor search finds the document closest to the query in embedding space. Anthropic has no embedding model, so this Python example uses Voyage AI's `voyage-4` through the `voyageai` package:

```python
import numpy as np
import voyageai

vo = voyageai.Client()

documents = ["Pool hours are 6 a.m. to 9 p.m.", "Lockers require a padlock."]
query = "When can I swim?"

doc_embds = vo.embed(documents, model="voyage-4", input_type="document").embeddings
query_embd = vo.embed([query], model="voyage-4", input_type="query").embeddings[0]

similarities = np.dot(doc_embds, query_embd)
print(documents[np.argmax(similarities)])
```

`np.dot` scores every notice against the question, which works because Voyage AI vectors have length 1. `np.argmax` gives the position of the top score, which identifies the most relevant document.